**Q: Our upload form has no size cap, and we only find out a submission was gigantic when the Claude API bill arrives. Can we catch it earlier?**

Yes. Put the token-counting endpoint in front of the model call as an ingestion gate, meaning a check that all user-supplied input passes before it is processed. Count the tokens first. If the payload is oversize by whatever threshold you set, pick one of three treatments: truncate it, summarize it, or route it to the Files API instead of placing it inline in the prompt.

Keep one limitation in mind when building the gate: the token-counting endpoint rejects server tools, so it won't accept a request that includes them.